**Q: We have one C# service class that calls both `client.Messages` and `client.Beta.Messages` on the Claude API. I'd rather not split it up. How can I keep both sets of types in a single file?**

Import the beta namespace normally and give the non-beta namespace an alias:

```csharp
using Anthropic.Models.Beta.Messages;
using NonBeta = Anthropic.Models.Messages;
```

With those two lines, a bare `MessageCreateParams` is the beta type, which goes with `client.Beta.Messages.*`. `NonBeta.MessageCreateParams` is the non-beta type, which goes with `client.Messages.*`.

The alias is needed because the Anthropic C# SDK (version 13.1.0) leaves some beta names unprefixed, so importing both namespaces directly makes those names ambiguous and produces compiler error CS0104. A file that uses only beta types can leave out the alias line.